**What a retried request carries: a textbook passage on client-side fallback**

A retry under client-side fallback is built from the request that was refused. Client-side fallback, a beta feature of Claude Platform, is SDK middleware that resends a refused request to models that the developer has listed. Each item in that list is called a fallback entry.

Because the retry reuses the original settings, it can contain something that the fallback model does not accept, and the retry then fails with a 400 error. Fast mode, which a request asks for with `speed: "fast"`, is a frequent source of this failure.

The repair belongs on the fallback entry. The error names a field, and the entry can treat that field in two ways. Assigning it a different value substitutes that value for the original one when the retry goes out. Assigning it `null` drops the field from the retry.

One 400 error falls outside this pattern. When the retry returns `thread_fingerprint_mismatch`, the remedy comes from client-side fallback's rules for message threads.

Streaming narrows what an entry can do in four languages. For a streamed request, the TypeScript, C#, Java and Ruby SDKs read just two things from an entry: `model` and `speed`. Any other setting placed there has no effect on the stream. A developer who finds an entry's setting ignored in one of these SDKs has two ways forward. The first is to put the value on the request itself. The second is to send that particular request with streaming switched off.